**Q: Which Ravio MCP tools deal with setting up salary bands?**

The Ravio MCP, Ravio's connector in the Claude marketplace, lists several tools for creating, extending and checking salary bands. Three of them create things: `create_band_group`, `create_band_location` and `create_bands_from_market`. Two extend what already exists, as their names indicate: `add_job_titles_to_band_group` adds job titles to a band group, and `add_geographical_location_to_band_location` adds a geographical location to a band location. For checking bands, there is `get_band_issues`. Ravio says that the connector gives Claude its compensation benchmarks alongside your own pay and salary bands, and using it requires an Admin, HR, Market Analyst, or Recruiter role on a paid Ravio plan.